**Usage and Cost Analytics API: no payer field**

The Usage and Cost Analytics API has no field stating who paid for usage, and no filter for it. A Linked billing app in Claude Platform OAuth (beta) infers the payer from the cost endpoint. There, `amount` is the app organization's own cost and `list_amount` is the list price. When a row shows `amount` at 0 and `list_amount` above 0, the linked customer usually paid for all of that row's usage.